**Q: Which tools does the Tracy AI Interviewer plugin expose? Exact names, please.**

Qode's Tracy AI Interviewer plugin for Claude, which sets up one-to-one AI video and audio interviews, lists 14 tools on its Claude marketplace page. In the alphabetical order of the listing, they are:

```
create_interview
create_top_up_link
get_balance
get_interview
get_open_link
get_results
invite_participants
list_interviews
list_participants
list_templates
set_host_name
set_open_link
suggest_interview
update_interview
```

Grouped by prefix, two names start with `create_`, four with `get_`, three with `list_` and two with `set_`. The remaining three are `invite_participants`, `suggest_interview` and `update_interview`.